A developer estimating monthly costs for a high-volume survey-analysis tool adds a line called "Anthropic fee for using our own bucket" and can't find a number for it. She also has nothing under her cloud provider's column.

The two columns should be reversed. Anthropic doesn't charge for customer-owned storage, the part of the Enterprise Frontier Safeguards (EFS) beta that keeps workspace data in a bucket in the customer's own cloud account. The customer's cloud provider does bill for it. Those charges cover storage, reads, writes, and key operations, plus any applicable network transfer.

Her estimate can drop the Anthropic storage line and add provider lines for each of those items. Key operations are on the list because the bucket, whether Amazon S3 or Google Cloud Storage, is encrypted with a key she creates.